**Q: I set `ending_date=2026-04-30` and April 30 is missing from my connector usage. Why? And what happens if I drop the parameter?**

On the Claude API's beta Get Connector Usage endpoint (Claude Enterprise plan, `read:analytics` key), `ending_date` is exclusive. To include April 30, end on the next day:

```
GET /v1/organizations/analytics/connectors?starting_date=2026-04-01&ending_date=2026-05-01
```

The value is a UTC date in YYYY-MM-DD format and is valid only together with `starting_date`. It can be at most today, and at most 366 days after `starting_date`. If you omit it, it defaults to today. That default is resolved once, when the first page is served, and reused for the rest of the pagination sequence, so the range stays fixed while you page through results.